**Didn't Rocket.new move to a different model for design work once users said its sites looked dated?**

No. Rocket considered that move and decided against it. The company had built its website-generation platform on Claude Sonnet 4 from the beginning, and it had spent months optimizing code quality and comprehensiveness with Claude. When the team looked at using a different model for design generation, it found that switching meant losing those gains. According to Anthropic's case study, the engineers refused that tradeoff and committed to getting both depth and design quality by investing further in Claude's capabilities. The design improvements that followed came from work with Claude Sonnet 4.5.